**Troubleshooting Presentation Materials Generated in Claude.ai**

These entries cover problems that arise when Claude turns a research paper into slides and speaker notes.

**Text overlaps, or slides look overcrowded.**
Claude can make formatting errors when it generates slides. The remedy is an explicit instruction in the prompt to check for mistakes. Ask Claude to verify that no text or elements overlap and to use appropriate font sizes, which prevents overcrowding.

**One slide isn't getting its point across.**
Identify the slide, explain what it should communicate and request alternative approaches. For example, tell Claude that slide 7 feels cluttered and its data visualization isn't clear, state your intended message, and ask for three different visual approaches. You then pick the one that fits best.

**The output is close but not quite right.**
Say specifically what to change. Working from that feedback, Claude can regenerate sections, adjust color schemes or restructure content. "Restructure the opening so that the problem comes before the findings" gives Claude a definite target, while "make it better" does not say what is wrong.

**A concept in your own research is hard to put into words.**
Tell Claude which parts you find difficult to explain clearly. Claude can help articulate complex concepts with clear language and relevant analogies. This is a recommended place to start when preparing, so it is worth raising early rather than waiting for a confusing slide to expose the gap.

In each case the first output is treated as a draft, and the conversation continues with a request that names the problem.